`remoteFileDownloads`, a Claude Desktop managed setting, accepts the value `all`. In v19.28495.1 (2026-12-15) the scope of `all` grew to also cover script files such as `.js`, `.ps1`, and `.bat`. Those three extensions were given as examples of script files. The same release ended the setting's beta status without changing its defaults.